# Decision guide: continuing a Claude Code conversation in the background

Several commands put an existing Claude Code conversation into a background session, which runs without a terminal and appears in agent view (`claude agents`, research preview). The choice depends on where the conversation is and on whether you want the original or a copy.

**The conversation is open in front of you: run `/background` or `/bg`.**
Background shell commands, `/loop` scheduled tasks, and backgrounded subagents keep running after the move, and a remote-server MCP task can too. A subagent moves only if everything it started is able to move with it. Launch configuration persists through `--mcp-config`, `--strict-mcp-config`, `--settings`, `--setting-sources`, `--add-dir`, `--plugin-dir`, `--fallback-model`, and `--allow-dangerously-skip-permissions`, plus any directories added with `/add-dir`.

**You are at the shell and want the same session to continue: pass its full ID.**

```bash
claude --resume 1f0e2c9a-6d0b-4c11-9f39-2a77c1d4e8b5 --bg "pick up where you left off and finish the migration"
```

With Claude Code v2.1.257 or later, this either keeps the same ID, leaving one row in `claude agents`, or starts a copy under a new ID. In the second case a `note:` line states why the session couldn't continue in place.

**You want a copy: add `--fork-session`.**
The copy is then deliberate, and no note prints.

**Forms that never continue in place.**

| Combined with `--bg` | Result |
|---|---|
| `--continue` | Always a copy |
| Bare `--resume` | Always a copy |
| `--resume` with a name | Always a copy |
| `--resume` with a file path | Always a copy |

Among these shell forms, only `--resume` with the full session ID can preserve the original ID.